**Choosing where to run computer use**

On Windows, the way to let Claude click and type in apps is the Desktop app, since the Claude Code CLI offers computer use only on macOS. Mac users can pick either. In the terminal, run `/mcp`, select `computer-use`, and choose **Enable**. In Desktop, flip the toggle in Settings. Someone who wants a choice about whether hidden apps reappear automatically needs Desktop, where auto-unhide is optional, as the CLI keeps it on permanently. Pro, Max, and Ultra plans include computer use, and Team and Enterprise get it as a public beta.